**`inferenceModelPricing` in Claude Desktop on 3P**

`inferenceModelPricing` ("Model pricing") is an object-array key for Claude Desktop on 3P (third-party), available since version 1.37937.0. Its per-model rates replace Anthropic list price in the Usage page's estimate, and it is ignored while `inferenceModelPricingEnabled` is off. Each entry requires all five fields below, with rates in USD per million tokens. `cacheWritePerMtok` covers 5-minute and 1-hour writes alike. `name` is a listed model ID or another ID or alias that the provider serves, and a built-in Claude ID also covers its dated and provider forms. These rates are placeholders.

```json
{
  "inferenceModelPricing": [
    {"name": "claude-sonnet-5",
     "inputPerMtok": 1,
     "outputPerMtok": 1,
     "cacheReadPerMtok": 1,
     "cacheWritePerMtok": 1}
  ]
}
```